A trivia game generates questions with Claude on Amazon Bedrock during live evening events, when traffic spikes. Uptime is the developer's main concern, and the game has no rule about where its requests are processed. He has considered writing his own logic to hop between regions.

Bedrock's global endpoints fit this case and are the recommended option on `bedrock-runtime`. They route each request dynamically to regions with available capacity, which provides maximum availability and uptime. They carry no pricing premium. They also work best for applications where data residency, meaning where data is handled geographically, is flexible, as it is for this game.

Using one means adding the `global.` prefix to the base model ID, for example `global.anthropic.claude-opus-4-6-v1`. Endpoint types differ by model, so he should confirm that his model offers a global endpoint.